Panes are the building blocks of the Code tab in the Claude Desktop app (v1.2581.0 or later), and you can arrange them in any layout. The available panes are chat, diff, browser, terminal, file, plan, tasks, and subagent, along with the iOS Simulator on macOS. Drag a pane by its tab or by the handle at its top to reposition it, and drag a pane edge to resize it. `Cmd+\` on macOS or `Ctrl+\` on Windows closes the focused pane.